Priya, a backend developer, has spent the Code with Claude 2026 StockPilot workshop breaking an overgrown inventory-management agent into smaller parts. Her edits work, and she wonders how to hand them in along with her opinion of the session.

The GitHub repository anthropics/cwc-workshops includes a skill for this, a file of instructions for Claude, at `agent-decomposition/.claude/skills/submit-solution/SKILL.md`. Named `submit-solution`, it guides an attendee through committing their decomposition of the starter agent, which lives in `agents/starter/agent.py`, and opening a pull request. That pull request carries two things: the solution itself and the attendee's feedback on the workshop. Following the skill, Claude asks Priya about her experience, shows her the changes, commits and pushes them, opens the pull request and gives her its URL.